**So I ran `cargo add anthropic`, and I know Claude is offered through cloud platforms too. Where in this crate does that support live, and where can I see how each one is configured?**

Cloud support in the Claude API Rust SDK is organized per platform. Every supported platform has its own Cargo feature, which you enable, and its own client under the `anthropic::platforms` module. Amazon Bedrock, for instance, uses the `bedrock` feature:

```bash
cargo add anthropic --features bedrock
```

For setup details, read the crate itself. Once installed, its source is under `~/.cargo/registry/src/`, and `src/platforms/<module>/mod.rs` shows how to set up each platform's client. Anthropic's online Rust SDK page lists the supported platforms. The SDK is in beta, so a minor release such as 0.1 to 0.2 can change its interface.